A technical writer is assembling a reading list for teammates who are new to the Model Context Protocol (MCP). His bookmarks include several GitHub projects about background jobs and server notifications, and the similar names leave him unsure which is which.

The MCP Tasks and Events Working Group has three repositories, all under the `modelcontextprotocol` organization:

```
modelcontextprotocol/ext-tasks
modelcontextprotocol/ext-events
modelcontextprotocol/experimental-ext-triggers-events
```

The first, `ext-tasks`, is the repository of the Tasks extension, MCP's foundation for durable asynchronous execution, and it pairs with SEP-2663: Tasks Extension. The second, `ext-events`, is the repository of the Events extension and pairs with SEP-3415: Events Extension. (SEPs are numbered MCP specification proposals.) The third, `experimental-ext-triggers-events`, is the group's incubation repository. On his list he should label that one as incubation, so that teammates looking for the Events extension go to `ext-events`.